`GetVideoOrderList()` belongs to `IMeetingVideoController` in the Zoom Meeting SDK and returns the current video order. Its return type is `IList<unsigned int>*`, a pointer to a list of user IDs. In the Zoom plugin's advanced video example, the pointer is checked for null first, and the list is then walked with `GetCount()` for the length and `GetItem(i)` for each entry.

```cpp
IList<unsigned int>* orderList = videoCtrl->GetVideoOrderList();
if (orderList) {
    for (int i = 0; i < orderList->GetCount(); i++) {
        unsigned int userId = orderList->GetItem(i);
        // Process ordered user IDs
    }
}
```